**Q: What happens when a really long Claude chat in Excel fills up? Should I be starting over by hand before that point?**

The Claude for Excel add-in handles long sessions for you through a feature called auto-compaction. When a conversation gets longer, it is automatically compacted into a new conversation so that it avoids running out of context.

Auto-compaction deals with conversation length, and usage limits still apply: Claude for Excel is tied to your existing Claude account and is subject to that account's usage limits. The support article "Understanding usage and length limits" covers the topic in more depth.